**Can I stop people in our Slack channels from changing Claude's settings?**

*We run Claude Tag, and members keep switching how chatty Claude is in their channels. Can I lock that down across a workspace?*

Yes. Claude Tag, which is Claude working in your Slack channels, has an Advanced setting called `Channel member edits`. Set it to `Block` on a workspace's page, or on the organization-wide Slack page, and the whole `Configure` page becomes read-only for members in every channel beneath it. Claude Tag also declines to change `How Claude participates` when anyone asks in Slack.

Channel managers are the exception. On Enterprise, an Owner or a Claude Tag admin can delegate a channel's setup to a channel manager, who can still edit the instructions and default model and change `How Claude participates` regardless of the block.